For a usage dashboard, a property management firm's developer wants each screening call from Anthropic counted once. He started hashing request bodies to invent a key, and his lookup of an ID header raised `KeyError` in production.

No hash is needed. Inference hooks, the Claude Enterprise-only feature that sends governed Claude requests to the firm's AI security server for a verdict, puts a unique delivery identifier in `webhook-id`. It equals `request_id` in the body and is meant to serve as an idempotency key. Anthropic's single retry after a failed connection attempt carries the same value.

A proxy can explain the `KeyError`. Anthropic sends header names in lowercase, but proxies are free to re-case them, so the lookup must ignore case. In Python:

```python
lowercased = {name.lower(): value for name, value in headers.items()}
delivery_id = lowercased["webhook-id"]
```